The `cold-start-interview` skill of the `legal-builder-hub` plugin tells Claude to explain how to connect any connector that shows as not connected, and it supplies example wording for Slack. The steps depend on the product:

```
Claude Cowork: Settings → Connectors → Add → Slack → sign in
Claude Code: add the Slack MCP to your config or via /mcp
```

The same example message adds that the plugin works without Slack and that connecting it makes update notifications real-time.